Resumable Messages, a beta feature of the Claude API, changes how a paused web search turn is continued. When a request enables the feature and the API pauses a long-running search turn with `stop_reason: "pause_turn"`, continue that response with its resumption token. A continuation request that enables Resumable Messages but carries no token can return a 400 error.